Best effort is the delivery guarantee for the Claude API's OpenTelemetry export. It means that a span, the record the API emits for a model request or a tool use that it runs, can be lost before it is delivered to a destination (the OTLP endpoint configured to receive spans). Once a span has been lost this way, the API can't send it again.